**Q: My OpenTelemetry trace for a Claude request has a span called `anthropic.compaction`. My code didn't create it. Where does it come from, and where does it sit in the tree?**

The Claude API emits that span, not the Anthropic SDK or your application. It appears for Messages API requests and for Managed Agents sessions when the API compacts the context, and its span kind is `INTERNAL`.

Its parent is the span of whatever was running when the compaction happened. For a Messages API request, that is the `anthropic.messages.create` span. In a Managed Agents session, it is the `anthropic.session.turn` span of the turn in which the API compacted the context.